**The `browser-toolset` example driver**

The `browser-toolset` directory of the `anthropics/claude-quickstarts` GitHub repository holds Anthropic's example browser driver. It is a minimal driver, in Python and TypeScript, for the beta browser toolset in the Python and TypeScript SDKs, which works with the Claude API's browser use tool. The driver controls Chromium through the Chrome DevTools Protocol. It is sample code to read and isn't production code.